A chief technology officer can spare only one person for an internal tooling project and asks whether that could ever be enough. Anthropic's case study on etoro, the trading and investing company, describes such a case. One etoro engineer, pair-programming with Claude, built the platform behind the company's internal agents. That engineer took it from the first line of code to company-wide production in ten weeks, and at peak shipped ten releases in nineteen days. The study says that before Claude this would have taken years, and it presents the project as a sign of a change in what a small team can build. It reports more than 20 agents, built on Claude Code, working alongside teams from IT operations to finance and marketing.